**Mock tools in the Agent SDK workshop**

The mock tools in Anthropic's Python Agent SDK workshop (anthropics/agent-sdk-workshop) know only the fictional companies, customers and services in the data files. Asking about a real company returns errors such as "No news found for 'Apple'" or "No customer data available". These messages list what is known, so the agent will usually self-correct. The guided demo covers Tinplate Merchant Systems, Bucklefern Commerce Holdings and Ironvane Freight Systems. Each breakout has separate data in `data/*.json`.